**Q: I'm new to writing trial protocols. What goes in the "Study Rationale" part of the FDA template that comes with Anthropic's clinical-trial-protocol skill?**

Section 2.1 Study Rationale needs two things: the problem or question, and the reason for conducting the clinical trial. The template is `FDA-Clinical-Protocol-Template.md`, an asset of the clinical-trial-protocol skill in the anthropics/healthcare GitHub repository. It is an NIH/FDA format for Phase 2 and 3 trials run under an Investigational New Drug (IND) or Investigational Device Exemption (IDE) application. When you state the problem, the template suggests describing the population, the disease, the current standard of care if one exists, and the limitations of knowledge or of available therapy.